**Is keeping earlier reasoning in the cache an Opus-only thing?**

*A teammate says that only Claude Opus holds on to thinking blocks once the human sends another message. We'd like to run Sonnet or Haiku.*

Your teammate's list is too short. With prompt caching on the Claude API, these models leave earlier thinking blocks in context and in the cached prefix by default, even after user content that isn't a tool result is added:

* Claude Opus 4.5 and later Opus models
* Claude Sonnet 4.6 and later Sonnet models
* Claude Haiku 5.5
* Every Claude Fable and Claude Mythos model

Claude Sonnet 5.6 and Claude Haiku 5.5 both qualify. Models outside this list remove the previous thinking blocks when such content arrives, which invalidates the cache.